**Which tools a compaction block can describe by value**

Custom tools are only one of the kinds that a beta Messages API `compaction` block can report in full within `tool_changes` under the compact-2026-09-04 beta. Web search, web fetch, BM25 or regex tool search, advisor, wait, memory, text editor, bash, code execution, computer use, the computer toolset, the browser toolset and MCP toolsets are all possible too. Whichever kind it is, the tool appears in the `definition` field of a `tool_definition` object, and the type covering these alternatives is `BetaResponseToolUnion`.